Law-office software sold by a small vendor includes an assistant built on Claude that the vendor's customers use. Ahead of an upgrade to Claude Opus 5.6, the developer has one task on the launch board, "get the OK from Anthropic", and plans to stay under legacy zero data retention (Legacy ZDR).

A platform that offers Claude to its own customers has two tasks. It asks its account team to confirm eligibility, and it accepts the Platform Zero Data Retention terms.

Two exceptions remove the second task. Terms the vendor signed earlier may already cover Claude Opus 5.6. Alternatively, if the account team confirms that the platform has only non-promptable offerings, those offerings don't need the Platform Zero Data Retention terms. The exception depends on the account team's confirmation, so the developer shouldn't classify the product alone and skip the terms.